**Filling in `external_key_ids`**

The data controls call for Enterprise Frontier Safeguards (EFS, beta) on Google Cloud maps each region to a key ID such as `{"us": "ekey_011CZkZFr7KpXc4nMgSvQh3w"}`. Those values come from registering the Cloud KMS key with Anthropic. Supply a `display_name`, plus a `provider_config` holding `"type": "gcp"` and a `key_name` shaped like `projects/KEY_PROJECT_ID/locations/LOCATION/keyRings/KEY_RING/cryptoKeys/KEY`, and read `id` from the response. In the Python SDK, the method that performs this registration is `client.organization.external_keys.create`, called while signed in with admin access.